An engineering manager has to estimate how much work a migration will take. Her team set up Anthropic's example server for reaching hosted agents, and the code has since changed repositories. Her question is whether the tools behave differently now or whether only the setup needs attention.

Only setup details changed. The Managed Agents MCP server moved from anthropics/claude-cookbooks to anthropics/claude-quickstarts, and its nine tools and both transports, the stdio server and the HTTP server, work the same way as in the old version.

Five things did change in the move: the directory is `mcp-server-typescript` instead of `cma-mcp`; the bearer token variable is `MANAGED_AGENTS_MCP_TOKEN`; the HTTP server binds `127.0.0.1` by default; `ALLOWED_AGENT_IDS` is new; and the environment is defined in `environment.yaml` and created with the `ant` CLI. Her estimate can cover those five items.